Ines leads a platform team whose developers already run Claude Code through Amazon Bedrock. She hears that Bedrock has a second way to reach Claude models and worries that trying it means issuing new keys and rewriting the team's credential refresh setup.

The second route is Mantle, an Amazon Bedrock endpoint that serves Claude models through the native Anthropic API shape instead of the Amazon Bedrock Invoke API. Her credential work carries over: in Claude Code, Mantle relies on the same AWS credentials as Amazon Bedrock and on the same `awsAuthRefresh` configuration.

Permissions are the part that doesn't carry over. Mantle's IAM actions sit under their own `bedrock-mantle:` prefix, so Ines has to grant those separately from the `bedrock:` actions. With credentials in place, a developer turns Mantle on by setting `CLAUDE_CODE_USE_MANTLE=1` along with an AWS region.